A jewelry maker asks for a multi-part video but never says how the parts should join. In that case the QuickDesign skill, part of anthropics/claude-plugins-community, has Claude ask "How should the segments cut together?" in a picker with three options. A banana edit here means a Nano Banana image edit that produces a new reference picture.

Single reference is the recommended option: the same source image for every segment, the cheapest, and the default for plain UGC, with Seedance producing natural variation. Angle-cut uses a banana edit per segment to get new angles, for a cinematic, podcast or second-angle look, at +12-48 credits per edit. Framing progression moves wide → medium → close, with a banana edit only for the macro middle segment; the skill suggests it for product reveals.